**Q: We're about to let our developers open SSH remote sessions from Claude Desktop on our servers. Everything runs on their laptops and only sends commands over SSH, so there's nothing to prepare on the servers, right?**

There is something to prepare. For an SSH remote session, Claude Desktop runs two programs on the host itself: a remote server and the Claude Code engine. Both are written into the SSH user's home directory, under `~/.claude/remote/srv/<version>/` and `~/.claude/remote/ccd-cli/`.

The host therefore has to meet a set of requirements, so check each one before users connect to it. The requirements cover the operating system, the C library on Linux, the shell, `git`, home directory space, memory, the SSH server's setup, sandbox packages, and network access.